**Overheard: two engineers, one of whom has never used Claude Managed Agents**

"We were told to evaluate the self-hosted version. Should I build something on Anthropic's hosted service first?"

"You can skip that. Using the hosted service first isn't a prerequisite. You do need the basic model. Managed Agents runs Claude as an autonomous agent. You define the agent, start a session, and then exchange events with it as it works. Learn four terms: agents, environments, sessions, and events."

"I keep seeing two things called self-hosted."

"The name tells you what you host. Sandboxes are the isolated workspaces where the agent's tools run. With self-hosted sandboxes, those are yours, and Anthropic still has the service and the model. The service is the API, the agent loop, and the storage. With self-hosted Managed Agents, you host that as well as the sandboxes, and the model is at Anthropic or at a provider you pick."

"And if we pick neither?"

"Then you're on cloud sandboxes, the default, where all three stay with Anthropic: sandboxes, service, and model."

"How do I get self-hosted Managed Agents?"

"Access is requested through your Anthropic account team. Check first whether you belong to a Claude Console organization that has it already. If you do, sign in to the Claude Console and switch to that organization."